The User provisioning section is where a Claude or Claude Console organization picks how users get their accounts. It offers three modes: Invite only, Just-in-time (JIT) and SCIM directory sync. In Claude, the section is under Organization settings > Organization and access, at claude.ai/admin-settings/organization. In Console, it is part of the Identity and access settings, at platform.claude.com/settings/identity.